A command line tool (CLI) connects Claude Code to a system through the same terminal command a developer would type. For a room booking system, Claude Code runs a command like this on the developer's computer:

```
rooms book --people 6 --at 14:00
```

The CLI is the right choice when the people who need the system use only Claude Code on their own computers and the system already has a CLI, because nothing new has to be built.